Every night, a retail support team's sync job pushes the returns policy into its agent's persistent notes. The first run succeeded, but the second failed with a `409`, because the job assumed that writing to the same location would overwrite the old text.

The notes are memories, text documents inside a memory store in Claude Managed Agents (beta). The job calls CreateMemory, which the SDK names `memories.create`:

```
POST /v1/memory_stores/{memory_store_id}/memories
```

Create places a memory at a `path`. When that path is already occupied, it returns `409` with `memory_path_conflict_error`, and the error includes `conflicting_memory_id`, the ID of the memory already there.

The job can handle this by reading `conflicting_memory_id` and sending the new `content` to `POST /v1/memory_stores/{memory_store_id}/memories/{memory_id}`, which updates by ID. Both requests use the beta header `anthropic-beta: agent-memory-2026-07-22`.